**Q: If I point Claude for M365's Vertex AI direct connection at our own proxy, I can drop every Google domain from the allowlist, right?**

Only some of them. You set the gateway or proxy in `gcp_base_url`, and that URL has to be on your allowlist. Connections made while the setting is in place skip the global endpoint `aiplatform.googleapis.com` and the regional endpoint `<region>-aiplatform.googleapis.com`.

Sign-in is unaffected, though. Vertex AI direct authenticates through Google OAuth, so the add-in still reaches `accounts.google.com` for the consent screen and `oauth2.googleapis.com` for token exchange and refresh. Keep those two open alongside your gateway URL.